A data analyst at a health insurer follows a simple rule: if a Claude tool opens and works, the company must have cleared it for claims data that identifies patients. His employer runs Claude Enterprise with the HIPAA configuration applied, the organization setting that brings Claude Code (local mode) and Cowork (local mode) under its Business Associate Agreement (BAA) with Anthropic.

His rule is unsafe. Under the HIPAA configuration, a Claude Code or Cowork feature can be available to members and still not be covered by the BAA. Anthropic's BAA tables give each feature two columns. "Availability" says whether members can use the feature, and "Coverage under your BAA" says whether the agreement covers it. He has to check both, and he should process protected health information (PHI) only with a feature marked Covered.